**We hold a lot of tokens across a lot of wallets, so I'm wondering how Claude gets through all of them when it pulls cost basis results from TRES Finance.**

It is told to paginate. The tres-cost-basis skill in the TRES Finance plugin for Claude Code calls the `assetBalance` query, which returns per-wallet asset rows, with these starting variables:

```json
{"limit": 50, "offset": 0}
```

The response includes `totalCount`. If `totalCount` is greater than 50, the skill has Claude increase `offset` by 50 and fetch again, repeating until all results have been retrieved. With 120 rows, for example, that means three requests, at offsets 0, 50 and 100.